An IT coordinator at a logistics firm, Tobias, gets the same question from three colleagues. One works in a terminal, one in a desktop app and one in a code editor, and each has heard that Claude Code's second-model input is going away. Each wants to know whether their own setup is affected.

Anthropic's December 21, 2026 announcement names all three places. The shutoff of Claude Code's experimental advisor feature, set for January 5, 2027, covers the Claude Code CLI (the command-line interface), Claude Desktop and VS Code. It applies when Claude Code is used through Anthropic's own API and apps, and Claude Enterprise in AWS Marketplace is excepted.

Tobias therefore checks how the company reaches Claude Code. If it goes through Anthropic's own API or apps, all three colleagues are covered. If the company uses Claude Enterprise in AWS Marketplace, the exception applies.